**Improving a prompt that gets an unhelpful answer from Claude**

A person who sends Claude a prompt and receives an answer that doesn't help can look at how the request was worded. If the wording is vague or general, the remedy is to state the task more precisely, because Claude does its best work when given clear and specific instructions. Someone who asked Claude to "fix this email" might instead say what should change, such as shortening it and making the tone friendlier.